A reading specialist supporting a K–12 math team is asked how long a quiz question's sentences should be for different ages.

She can point to the guidance Claude follows in Anthropic's `k12-check-for-understanding` skill. Each student-facing sentence holds one idea, puts the actor first, uses present tense and avoids idioms. Length depends on the grade band: about 8 words for K–2; about 12 words and at most one subordinate clause for grades 3–5; about 15 words for grades 6–8; and for grades 9–12, length comes from the mathematics.

A sentence that runs past its band should be split, because it "carries something the mathematics didn't ask for." The skill adds a point about story settings: a familiar context costs no reading, while an unfamiliar one must be understood first.